A person who was taken out of the Anthropic app in the Identity Provider (IdP) may still appear in a Claude or Claude Console user list even though login is blocked for them. The entry lasts until that person tries to log in or someone removes it manually. This is expected under Just-in-time (JIT) provisioning without group mappings, the mode where assigned users join at first login with the User role, each consumes an available seat, and role or seat type changes are made by hand.